A freelance web developer named Tomás watches his token use closely, because he builds small restaurant sites on thin margins. A friend suggests an add-on that makes Claude Code teach while it works, and Tomás asks whether it has a downside.

The add-on is Anthropic's Explanatory Output Style plugin, and its README puts a caution near the top: "WARNING: Do not install this plugin unless you are fine with incurring the token cost of this plugin's additional instructions and output." The warning names two costs. The plugin adds instructions at the start of every session, and those instructions ask Claude for brief educational explanations before and after it writes code, which is extra output. Since the plugin activates automatically once installed, Tomás should decide before installing whether the explanations are worth the tokens. If he installs it and changes his mind, he can disable or uninstall it.